Cloud bills climbed at Viktor's agency after several developers wired their own machine-creating scripts into Claude Desktop. As administrator, he wants only the company's approved option to remain.

Those options are `sshHostCommands` entries, which have Desktop run a command that creates a remote machine for a Claude Code SSH session. To allow only his entries and turn off users' own, Viktor sets `strictPluginOnlyCustomization` to `["hooks"]` when he deploys:

```json
{
  "strictPluginOnlyCustomization": ["hooks"]
}
```

If he already sets that key, he adds `"hooks"` to the existing array. There is a side effect to check first: the setting can also stop Claude Code hooks from user, project, and local settings, depending on his other managed sources. His own entries belong in Claude Code's MDM policy or managed settings file on each computer, since Desktop ignores `sshHostCommands` in server-managed settings.